# Worked Example: A Health Nonprofit's Board Package Built with Claude

Claude Academy's "Visualize program data" use case follows a health nonprofit preparing for a board meeting with the Claude app, with code execution and file creation enabled in settings.

**The request.** The prompt explains that the uploaded CSV holds quarterly metrics for six programs, among them Senior Health Education and Community CPR Training, and it lists columns such as completion rates, satisfaction scores and pre/post-test averages. It asks for a multi-sheet Excel dashboard and an 8-10 slide PowerPoint deck, identifies satisfaction, completion rates and learning outcomes as the board's priorities, and calls for consulting-firm quality in professional but warm colors.

**The workbook.** `Wellness_Reach_Program_Visualization_Suite.xlsx` contains Executive Dashboard, Program Data (with frozen headers and filters), Satisfaction Analysis, Learning Outcomes and Quarterly Comparison sheets.

**The deck.** `Wellness_Reach_Impact_Presentation.pptx` opens with a title slide and overview. Satisfaction rankings appear as a horizontal bar chart, quarterly participation trends as a line chart and knowledge gains by program as a clustered column chart. A top performers showcase and a slide of key insights and recommendations complete it.

**The findings.** Alongside both files, Claude summarizes the results, including a 94% completion rate and a 4.7/5.0 satisfaction score across 2,600+ participants.

**The follow-ups.** Further prompts in the same conversation extend the package. One asks for an additional analysis sheet showing how satisfaction and completion rates vary by participant age group and zip code. Another requests a deep-dive PowerPoint about the Mental Health First Aid program alone.